An esports league's Rust bot posts match recaps to the fan site, and now and then a recap stops after the second map. The bot publishes as soon as its read loop exits:

```rust
while let Some(event) = stream.try_next().await? { /* handle event */ }
```

The bot uses Claude Managed Agents (beta), where a session reports its work over an SSE (server-sent events) stream. That stream can end, or `try_next()` can return an error, while the agent's turn is still running, so leaving the loop proves nothing about completion. The events that justify stopping are `Event::SessionStatusIdle` with a `stop_reason.kind()` other than `"requires_action"`, and `Event::SessionStatusTerminated`. If the bot has seen neither, it should reopen the stream, read the history with `events.list(&session.id).auto_pager()`, and skip event IDs it already handled.